**Session began in auto mode, but Claude now waits for code**

*So I started Claude Code in auto mode this morning, flipped modes a few times, and now Claude just sits there until its Code Mode script finishes. Do I have to throw the session away?*

Try two things that keep it. This applies to experimental Code Mode (Claude's JavaScript makes the tool calls) when the session originally started in auto or `bypassPermissions` mode. First, press `Shift+Tab` repeatedly until you land back in the mode you started in. If Claude continues to wait, exit and, with Code Mode on, run:

```bash
claude --continue --permission-mode auto
```